`client.messages.create({ ..., stream: true })` is the lighter of two streaming calls in the Anthropic TypeScript SDK. It returns only an async iterable of the stream's events, which code reads with `for await`. Since it does not assemble a final message object for you, it uses less memory than `client.messages.stream(...)`, the helper that adds event handlers and accumulation.